Anthropic's Claude Cowork Product Guide recommends iterating in place rather than starting over. Its rule of thumb is that if the first draft is 80% right, the user should tell Claude Cowork what to change. The guide gives two reasons for this: Claude Cowork remembers the conversation, and it edits faster than it regenerates from scratch. Iterating in place means revising the existing draft instead of requesting a fresh one.